**`windows-install` and the profile grant in Anthropic Sandbox Runtime (srt)**

`windows-install`, available in code as `installWindowsSandbox()` and `installWindowsSandboxAsync()`, applies the profile read grant of Anthropic Sandbox Runtime (srt) on Windows (alpha). The grant is kept on disk and lets sandboxed commands read the profile's tool directories. It is made right after the elevated step, without elevation, as and for the user whose process called the install, even when a different administrator account answered the elevation prompt. The outcome appears in the result:

```typescript
// r.profileGrant: { applied: true, userSid, result } | { applied: false, reason }
```